The `{:#}` format specifier prints the whole `anyhow` context chain of an error on one line. The Rust version of the Model Context Protocol (MCP) "Build an MCP client" tutorial uses it in `chat_loop`, the interactive terminal method, to display errors returned by `process_query`, the method that handles each user query. The error is printed and the client keeps running.

```rust
match self.process_query(query).await {
    Ok(response) => println!("\n{}", response),
    Err(err) => println!("\nError: {:#}", err),
}
```